# Decision guide: choosing an activity type for member-related questions

The Compliance API endpoint `GET /v1/compliance/activities` accepts the query parameter `activity_types[]` to filter activities by type. It cannot be combined with `exclude_activity_types[]`. The questions below each lead to a particular type.

**"Why do SSO users now get a magic link step?"** Filter on `org_magic_link_second_factor_toggled`, which is recorded when the organization's magic link second factor is toggled. Its boolean `enabled` describes the state after the change: true means that members signing in with SSO must also complete a magic link as a second factor.

**"Whose profile picture was taken down?"** Use `org_member_avatar_removed`. It covers an administrator removing another member's profile picture, and `user_id` holds the tagged ID of the member who lost the picture.

**"When were member invites switched off or on?"** Two types are needed, because each direction has its own: `org_member_invites_disabled` and `org_member_invites_enabled`. Both record an admin's action for the organization. Neither has an `enabled` flag; they hold only `type`, `actor`, `id`, `created_at`, `organization_id` and `organization_uuid`.

**"What happened to a skill or plugin that was waiting for library review?"** A member can submit their own skill or plugin for publication into the organization library. If the pending submission was withdrawn before any reviewer decided on it, the feed shows `org_library_submission_withdrawn`. There, `source_plugin_version_id` gives the version that had been submitted, and `reason` is `"requester"`, `"source_removed"` or `"unspecified"`. An accepted or denied submission appears as `org_library_submission_resolved` instead.

Whichever filter is chosen, a page can hold fewer than `limit` activities while `has_more` is `true`, so paging continues until `has_more` is `false`.